Anthropic's test impact analysis service, also called its test selection service, decides which tests run on each pull request. Sachin Malhotra's September 14, 2026 article on scaling it tracked one measure across the service's redesign: the hourly maximum of queued, unprocessed job-result events, meaning CI results waiting to be recorded. Before the redesign, a backlog of those events built up on most days and grew week over week. After Anthropic cut over to the redesigned service and tuned it, the hourly maximum was flat.